A dashboard shows that a Claude API chat feature starts responding quickly, yet users report staring at an empty reply for many seconds. Both can be true when the model thinks before answering. The dashboard may be recording the arrival of the first token of any kind, thinking included, which is time to first token (TTFT). The users are feeling the delay until output that they can use appears, which is a separate measure called time to first visible output.